**Q: Isn't Reciprocal Rank Fusion strictly a two-list thing, one for vectors and one for BM25?**

That limit doesn't exist. Reciprocal Rank Fusion (RRF), the method that merges search results by rank position instead of raw score, works regardless of how many search indexes you combine. The formula shows why:

```
RRF_score(d) = Σ(1 / (k + rank_i(d)))
```

The sum runs over the search results, where `rank_i(d)` is document `d`'s rank in the i-th one and `k` is a constant, typically 60. Another index adds another term. The hybrid RAG pipeline in Claude Academy's course on Claude with Google Cloud's Vertex AI starts with vector search and BM25 keyword search, but it isn't confined to that pair, and a third index can join the fusion.